**Field guide: what a Compliance API group record tells you, and where to look next**

List Compliance Groups in the Compliance API returns records like this one for a Claude Enterprise directory:

```json
{
  "id": "rbac_group_01P9qRsTuVwXyZa2BcDeFgHjK",
  "name": "Engineering",
  "description": "Engineering team members",
  "source_type": "scim",
  "roles": ["rbac_role_01N2pQrS8tUvWxYz5AbCdEfGh"],
  "created_at": "2025-06-01T10:00:00Z",
  "updated_at": "2025-06-15T14:30:00Z"
}
```

**`source_type`** records where the group came from. The value `scim` means that an external identity provider synced it through SCIM (System for Cross-domain Identity Management). The value `direct` means that someone created it manually through claude.ai.

**`roles`** holds IDs only, for the role-based access control (RBAC) roles assigned to the group. The IDs match those returned by List Compliance Roles, `GET /v1/compliance/organizations/{org_uuid}/roles`, whose records supply each role's `name`, `description`, `created_at` and `updated_at`. That list is paginated with the same `limit` and `page` parameters as the organization users endpoint. Get Compliance Role fetches a single role by ID. Either role call needs the `read:compliance_org_data` scope.

**Permissions** come from List Compliance Role Permissions, which shows what a role is granted at present. Earlier assignments and permission changes are found in the Activity Feed, under RBAC activity types such as `rbac_role_assigned` and `rbac_role_permission_added`.

**Members** are fetched separately through List Compliance Group Members, which requires `read:compliance_user_data`. A member record includes `user_id`, `email`, `created_at` and `updated_at`. For the person's full name, find the same ID in the organization users list, where records carry `full_name`.